**Q: I've assumed that anything Legora drafts comes out in a generic house style that ignores how our firm writes. Is that so?**

Legora's Claude Marketplace listing claims otherwise. It says the drafting capability generates first drafts of agreements and memos that reflect the firm's own conventions. The exact line is: "Generate first drafts of agreements and memos that reflect your firm's own conventions." Note the wording on scope: the listing speaks of first drafts, and it names two document types, agreements and memos. Legora is a legal work platform powered by Claude, and drafting is the last of the four capabilities in its listing, after legal research, contract review and due diligence.